**GKE maintenance exclusions during a sandbox move**

A maintenance exclusion holds the automatic upgrades of Google Kubernetes Engine (GKE) while you move self-hosted Claude Managed Agents sandboxes from the Agent Sandbox `v1alpha1` API to `v1beta1`. The move has to be finished before the exclusion ends. Your GKE version selects the exclusion:

| GKE version | Exclusion |
| --- | --- |
| 1.35, or a 1.36 patch from 1.36.3-gke.1767000 | `no_minor_upgrades` |
| An earlier 1.36 patch, or 1.37 | `no_upgrades` |

GKE limits how long a `no_upgrades` exclusion can last.